`--fork-session` gives you a Claude Code session that doesn't follow an existing MCP task, the long job that a Model Context Protocol server runs itself. A brand-new session doesn't follow it either, nor does resuming in a one-shot run of this form:

```bash
claude -p "<prompt>"
```

To follow the task, attach to the session that has it. You can also resume that session interactively, or resume it with `--input-format stream-json`.